# Worked Example: Reloading Mid-Answer in the Road Trip Planner

A user of the road trip planner, a Claude Managed Agents quickstart in `anthropics/claude-quickstarts`, asks for a 5 day trip split between Zion and Bryce Canyon. The reply is streaming, and halfway through the user reloads the page.

**Step 1: the browser reconnects.** The page keeps one EventSource on `/api/stream`, a thin proxy of the session's SSE (server-sent events) tail that keeps the API key server-side. The browser owns reconnection, and before anything else each connect re-fetches the session's event log. The re-fetch is needed because the Managed Agents stream only tails new events and does not replay old ones, and because previews, the speculative events that carry text token by token, are never persisted.

**Step 2: history is rebuilt.** The fold in `src/lib/transcript.ts` converts the fetched events into renderable turns. It is the same fold that runs over the live event array, so the reloaded page matches what streaming rendered, including turn stats.

**Step 3: stray deltas arrive.** The reloaded client attached mid-generation and never saw the current preview open. It drops the deltas for that preview. When the buffered event arrives, it delivers the whole message at once.

**A variation without the reload.** Suppose the user stays on the page and the model request errors partway through. The client holds a partial snapshot built from previews, but an errored request never produces its buffered event. The request's terminal `span.model_request_end` event drops the snapshot instead.